**Quick way to log every MCP tool call in the Agent SDK?**

Inspect the assistant messages that `query()` yields and pick out content blocks whose name begins with `mcp__`, the prefix on MCP tool names such as `mcp__github__list_issues`. With the TypeScript Claude Agent SDK, the blocks are in `message.message.content`:

```typescript
if (message.type === "assistant") {
  for (const block of message.message.content) {
    if (block.type === "tool_use" && block.name.startsWith("mcp__")) {
      console.log("MCP tool called:", block.name);
    }
  }
}
```

With the Python SDK, import `AssistantMessage` from `claude_agent_sdk` and loop over `message.content`:

```python
if isinstance(message, AssistantMessage):
    for block in message.content:
        if hasattr(block, "name") and block.name.startswith("mcp__"):
            print("MCP tool called:", block.name)
```

Both snippets go inside the loop over messages and print each tool's name.